BioPipelineBench, single-cell RNA analysis and structural biology are among the biology benchmarks on which Anthropic reports notable improvements for one of its models. Anthropic cites these results on its life sciences page as support for using Claude on scientifically complex work such as genomic data analysis and experiment design. The model version credited with the improvements is Claude Opus 4.8.